Tomasz, a freelance developer, is packaging a few helper prompts as a Claude Code plugin. He expects a long form of mandatory metadata, and he also wonders where to declare settings that each user should be asked for.

Both concerns belong to the plugin manifest, which is the `plugin.json` file in the plugin's `.claude-plugin/` directory. It contains the plugin's metadata and the `userConfig` values that Claude Code prompts the user for.

The file asks for very little. Claude Code loads a plugin that has no manifest at all, and when the file exists, only `name` is required inside it. This is enough for `.claude-plugin/plugin.json`:

```json
{
  "name": "my-plugin"
}
```

Tomasz can start with that single field. When he wants Claude Code to prompt users for values, the manifest is where the `userConfig` values go, alongside metadata such as `version` and `description`.